**`upstream.disable_ip_validation`**

`upstream.disable_ip_validation` is a setting of the MCP tunnel proxy (Claude Platform, research preview) that defaults to `false`. Setting it to `true` turns off upstream IP validation entirely. It is mutually exclusive with `upstream.allowed_ips`, the field that names the IPv4 CIDR ranges or single addresses the proxy may connect to. With neither field changed, validation stays on and permitted upstreams are those in the RFC1918 private ranges.